Lucía is turning numeric sign-in failures into friendly messages for a tutoring app on Windows. She has handled wrong passwords, but testers also hit failures involving text-message codes and birth dates.

For the Zoom Windows Meeting SDK v6.7.2.26830, the Zoom plugin's troubleshooting guide gives these higher login codes:

- 7 `LoginFail_SMSCodeError`: SMS verification code error
- 8 `LoginFail_SMSCodeExpired`: SMS verification code expired
- 9 `LoginFail_PhoneNumberFormatInValid`: phone number format invalid
- 10 `LoginFail_LoginTokenInvalid`: login token is invalid
- 11 `LoginFail_UserDisagreeLoginDisclaimer`: the user disagreed with the login disclaimer
- 12 `LoginFail_Mfa_Required`: MFA is required
- 13 `LoginFail_Need_Bitrthday_ask`: date-of-birth information is needed
- 100 `LoginFail_OtherIssue`: other issue

Code 13's name is spelled "Bitrthday" in the guide, so Lucía should copy it exactly. The list jumps from 13 to 100.